It can be tempting to refresh credentials as part of an upgrade, but one MCP tunnel credential in Claude Enterprise should be kept out of that routine. Rotating it drops the connection of the tunnel clients that use it. The credential is the **Beta token** shown on some tunnels' pages, and the rule for tunnels on release 3.0.0 or later is not to rotate it for an upgrade.